A book club's group chat has a Claude-powered moderator that opens each meeting with a question, after which four members may reply before it speaks again. The code, written in mid-2024, inserts a fake "hi" at the top of the history and empty moderator lines between members.

Both patches target rules that the Messages API dropped on October 8, 2024. From that update on, the first input message no longer had to be a `user` message, so the history can begin with the moderator's `assistant` turn. Consecutive `user` or `assistant` messages were also combined into a single message instead of causing an error.

The developer can delete the filler. Since four `user` messages in a row become one message, it makes sense to put each member's name inside the text so the speakers stay distinguishable.